`$ACTIONS_ID_TOKEN_REQUEST_URL` with curl and `core.getIDToken(audience)` in `actions/github-script@v8` are equivalent ways for a GitHub Actions step to fetch its OIDC identity token for Claude Workload Identity Federation. Both examples below request the audience `https://api.anthropic.com` and save the JWT (JSON Web Token) at `/tmp/gha-jwt`.

Shell:

```yaml
- name: Fetch GitHub OIDC token
  run: |
    curl -sS -H "Authorization: Bearer $ACTIONS_ID_TOKEN_REQUEST_TOKEN" \
      "$ACTIONS_ID_TOKEN_REQUEST_URL&audience=https://api.anthropic.com" \
      | jq -r .value > /tmp/gha-jwt
```

JavaScript:

```yaml
- name: Fetch GitHub OIDC token
  uses: actions/github-script@v8
  with:
    script: |
      const fs = require('fs');
      const token = await core.getIDToken('https://api.anthropic.com');
      fs.writeFileSync('/tmp/gha-jwt', token);
```